**How do I report a bug or suggest a feature for MCP Apps?**

*I hit what looks like a bug while building an interactive UI with MCP Apps, and I also have a small idea that would make it nicer to use. Do those go to two different places?*

Both go to the same place. Open an issue on the `modelcontextprotocol/ext-apps` GitHub repository at https://github.com/modelcontextprotocol/ext-apps/issues. That tracker takes the problems you encounter with MCP Apps, the Model Context Protocol extension for interactive UI applications, and it takes ideas for improvements too. MCP Apps is under active development, and this kind of feedback is invited. A different channel applies only to broader talk about the extension's direction, which belongs in the repository's GitHub Discussions.